Upgrading an executor, the model that uses the advisor tool, from Claude Fable 5.1 to Claude Fable 5.2 can leave it paired with an advisor that no longer qualifies. An advisor still set to `claude-fable-5-1`, for example, doesn't meet the requirement, because a Claude Fable 5.2 executor needs a Claude Fable 5.2 or Claude Mythos 5.2 advisor. Update the advisor's `model` to `claude-fable-5-2`, or to `claude-mythos-5-2` if your organization is verified through one of Anthropic's verification programs.